`invoker_iam_disabled` is a variable in the Claude Gateway Terraform (Cloud Run) example of anthropics/claude-code that turns off the Cloud Run invoker IAM check. That check has to be opened or disabled because the gateway runs its own OIDC. Setting the variable to `true` is the preferred option: it creates no `allUsers` binding, and it works in organizations under Domain Restricted Sharing.

```hcl
invoker_iam_disabled = true
```